**Checklist: a quarterly review of a Claude Opus 5 workload**

Claude Opus 5 is a legacy model that is still available, and Anthropic suggests considering a move to Claude Opus 5.6. A short recurring review keeps that decision tied to current information.

- [ ] **Confirm support status.** Open https://platform.claude.com/docs/en/about-claude/model-deprecations. The Model deprecations page lists lifecycle status and retirement commitments across all Claude models, so use the same visit to look up the other Claude models your team runs. Claude Opus 5 is Active (legacy), with retirement not sooner than July 24, 2027.

- [ ] **Recompute the monthly bill.** Suppose the workload uses 10 million input tokens and 2 million output tokens. On Claude Opus 5, at $5 and $25 per million, that is $50 + $50 = $100. The same token counts on Claude Opus 5.6, at $4 and $20, come to $40 + $40 = $80.

- [ ] **Apply discounts from the full price list.** The Pricing page, https://platform.claude.com/docs/en/about-claude/pricing, includes batch discounts and prompt caching rates. Batch API requests are 50% off, which turns the $100 above into $50. A cache read costs $0.50 per million tokens on Claude Opus 5. Look the rate up again for each model you compare, because it varies by model.

- [ ] **Attach the safety reference.** If the review notes mention how the model was assessed, cite the Claude Opus 5 system card, hosted on anthropic.com at https://www.anthropic.com/claude-opus-5-system-card. It documents the safety evaluations of Claude Opus 5 along with the deployment decisions made for it.

- [ ] **Record the outcome.** Write down "stay on `claude-opus-5`" or "plan migration to Claude Opus 5.6", with the date of the check.